**Q: I'd love for Claude Code on my laptop to react when CI fails or when a message lands in Discord. Is that what Remote Control does?**

That job belongs to Channels. A Claude Code channel pushes events from a chat app like Telegram or Discord, or from your own server, into Claude running on your machine in the CLI. To set one up, install a channel plugin or build your own. Channels are best for reacting to external events like CI failures or chat messages.

Remote Control has a different trigger: you start or drive a session yourself from claude.ai/code or the Claude mobile app, which makes it best for steering in-progress work from another device.